**I'm new to design and trying out Anthropic's theme-factory skill. Which fonts does the Golden Hour theme use for titles and for regular paragraphs?**

Both come from FreeSans. Golden Hour, a theme in the theme-factory skill of the anthropics/skills GitHub repository, sets headers in FreeSans Bold and body text in FreeSans. Your titles would therefore use the bold face, and ordinary paragraphs would use plain FreeSans. The typography entries in `skills/theme-factory/themes/golden-hour.md` read:

```
- **Headers**: FreeSans Bold
- **Body Text**: FreeSans
```

These fonts accompany the theme's warm autumnal palette, in which Chocolate Brown (`#4a403a`) is the color for dark text and Warm Beige (`#d4b896`) is the color for neutral backgrounds.